**What are my options for actually calling Voyage AI? I'm scoping a retrieval layer for a Claude project and want the full list before I pick.**

There are three ways to request embeddings with a model API key from MongoDB Atlas:

- **Python:** the official `voyageai` package, version 0.3.7 or later for Atlas keys.
- **HTTP:** direct requests to the Atlas Embedding and Reranking API, for example at `https://ai.mongodb.com/v1/embeddings`.
- **TypeScript:** Voyage AI's official client, with its `environment` option set to `https://ai.mongodb.com/v1` when the key comes from Atlas.

The HTTP route suits a language that has neither client, and you can try it from a terminal with `curl`. All three reach Voyage AI's models rather than Anthropic's, because Anthropic doesn't offer an embedding model.